**A small gain can hide inside ordinary score variation**

Picture a prompt rewrite for a Claude app that is expected to lift an eval score by two points, while the trial run's scores already wander by more than that with nothing changed. A full paid run would struggle to show the gain. Writing the hoped-for change beside the background variation reveals the problem while it is still cheap to address. That background variation, taken from the pilot, is the eval's noise floor.